**I'm new to plugins and I see something called connect-mailopoly bundled with Mailopoly. What is it for, and when is it supposed to be used?**

It is the sign-in piece of the Mailopoly plugin for Claude. The description of `connect-mailopoly` begins, "Sign in to Mailopoly so its email tools work," so its purpose is to get you signed in to Mailopoly, which those tools need. The description also says when it applies: it is to be used when the user asks to connect, sign in to, log in to or set up Mailopoly. A request such as "set up Mailopoly" or "log me in to Mailopoly" matches that wording. It is one of two components in the plugin; the other is the connection named Mailopoly.